**A message typed while the agent is busy**

An operations engineer at a ferry company chats with an internal agent built on the Claude Agent SDK. He asks it to look through some log files and, while it is running tools, adds, "Only the morning sailings." He then gets one combined reply and files a bug with the developer.

This is how streaming input works when a session stays open for more messages. A message sent during tool calls reaches Claude after those tool calls finish, and Claude then answers it and the earlier message in one response. There is one other outcome: if the turn ends first, Claude starts a new turn for the message.

The developer should handle both cases. If the app needs each message answered in its own response, it should wait for the previous response's result message before sending the next one.